A hotel group opens a new regional office with its own Slack workspace inside the company's Enterprise Grid, which is already connected to Claude. The developer responsible tries to add that workspace by hand and is refused.

Claude Tag read-only mode explains the refusal: while it is on, adding a workspace of a connected Grid by hand is refused, even for an organization owner. A permitted path exists. Using Claude in a Grid workspace for the first time is allowed, and it sets the workspace up automatically, so someone in the regional office can simply start using Claude there.

A different case is a workspace or Grid that isn't connected yet, such as one from an acquired hotel chain. Making a new connection is allowed for an organization owner. The Claude Tag API is a beta for Claude Enterprise organizations only.